Desktop Commander, listed on the Claude marketplace as an extension for local files and the terminal, has four tools for configuration and usage. `get_config` and `set_config_value` deal with configuration, one reading it and one setting a value. `get_usage_stats` returns usage statistics and `get_recent_tool_calls` returns recent tool calls.